A person reads the reply, and every delimited block and outbound check lives there, so a document left only on disk has not been seen or checked by anyone. For that reason Claude is told to put the full text of each document into its reply, with a Word or Excel copy as an optional extra and `.txt` ruled out. Only the connection plan is handled differently: Claude saves it and names the file, printing it whole only if writing a file is impossible. This rule comes from the `custom-connector` skill in Claude for Manufacturing, a reference implementation published in `anthropics/claude-plugins-official`.